# Expected Rejection or Real Fault? Comparing Three Zoom Webhook Failures

A chatbot for Zoom Team Chat receives events as webhooks, POST requests that Zoom signs so the server can verify their origin. Three failures involve verification in some way, and the webhook guide in the Zoom plugin for Claude (anthropics/knowledge-work-plugins) treats them differently.

The first comes from a developer's own manual test. The guide sets a base URL and posts a dummy event with curl:

```bash
WEBHOOK_BASE_URL="http://YOUR_DEV_HOST:4000"

curl -X POST "$WEBHOOK_BASE_URL/webhook" \
  -H "Content-Type: application/json" \
  -d '{"event":"test"}'
```

The command sends no `x-zm-signature` header, the header in which Zoom puts its signature, and the guide says in advance that the request will fail verification.

| Situation | What appears | Guide's verdict | Action |
|---|---|---|---|
| Manual curl POST | "Invalid webhook signature" | Correct, expected result | None |
| Webhook signature check failing | "Invalid signature" | The secret token is wrong | Verify that `ZOOM_VERIFICATION_TOKEN` matches Zoom Marketplace |
| Zoom validating the endpoint URL | Validation fails | The response format is incorrect | Return plainToken and encryptedToken |

The first two messages read almost alike but mean different things. After a hand-sent curl request, the rejection is what should happen. As a troubleshooting symptom, "Invalid signature" points to a mismatch between the token in the server's environment and the value in Zoom Marketplace. The third case concerns the server's reply: Zoom sends a validation request when the URL is saved, and the endpoint must answer with both token fields.